**`managed-config.txt` in the diagnostic report**

`managed-config.txt` is a file in the Claude Desktop diagnostic report that admins use to verify MDM-delivered settings for Claude Desktop on 3P, the desktop app on a third-party cloud provider. With MDM delivery, the first check is that the in-app configuration window opens read-only. On Windows that check is not enough, because a misspelled value locks the window too. Admins should compare each value in `managed-config.txt` with the value they set.